**`ANTHROPIC_BASE_URL` when the console gateway is unusable**

`ANTHROPIC_BASE_URL` set to the gateway's address on a computer doesn't keep personal credentials out of a Claude Code terminal session. When Claude Code can't use the gateway or base URL from the Enterprise Admin Console, the session uses the provider and credentials set on the computer, and these can be the developer's own Claude login or API key. If nothing on the computer sets a provider, Claude Code doesn't start, and it doesn't send prompts to the Anthropic API with the developer's own login or key.